`/index-check` and `/page-speed-check` are commands included in the Windsor.ai for Organic Traffic plugin for Claude. `/index-check` uses Search Console URL inspection to check how Google indexes a list of URLs, and it checks the state of the property's sitemaps. `/page-speed-check` draws on PageSpeed Insights to give Core Web Vitals and the performance score for the site's top organic landing pages.